A school district's timetable assistant has a "retire" button for uploaded instruction bundles. It removes each revision one by one and then the bundle itself. Since the team dropped a beta header from its Claude API calls, the last revision refuses to go and returns a 400 error.

The bundles are custom Agent Skills, and the Skills API reverses its delete rules depending on the optional `skills-2025-10-02` header. With the header, deleting a Skill fails with a 400 error while any version exists, and removing the only version is allowed, leaving an empty Skill.

Without it, deleting a Skill's only version returns a 400 error. The options are to upload a replacement version first or delete the Skill, which removes all versions with it. In the Python SDK:

```python
client.skills.delete(skill_id="skill_01AbCdEfGhIjKlMnOpQrStUv")
```

If the old refusal served as a safeguard, the button needs its own check.